`[ -f "$B" ] || B="$R/build-report-lite.mjs"` is the fallback test in the shell pattern that builds a Claude API skill eval report. It keeps the full builder when the file exists and switches to the lite one otherwise:

```bash
R="<base directory>/shared/evals/report"   # the "Base directory for this skill" shown when the skill loaded
B="$R/build-report.mjs"; [ -f "$B" ] || B="$R/build-report-lite.mjs"
node "$B" .claude/hillclimb/<flow>/
```

The base directory is spelled out in `R` instead of being entered with `cd`, because the flow directory argument is relative to the user's project. `bun` can replace `node` when it is the runtime on PATH.